**`type`, `skill_id` and `version` in a skill entry**

`type`, `skill_id` and `version` are the three fields that name an Anthropic pre-built Agent Skill in a Claude Messages API request. `type` is `"anthropic"`, `skill_id` is an ID such as `pptx`, `xlsx`, `pdf` or `docx`, and `version` is `"latest"`. The entry sits in the `skills` list of `container`, which must be accompanied by the code execution tool on the same request. In Python:

```python
container={"skills": [{"type": "anthropic", "skill_id": "pptx", "version": "latest"}]}
```